# Worked example: wiring a new reference table into the fraud-detection skill

Suppose you maintain the fraud-detection skill in Anthropic's `anthropics/healthcare` repository and a detector needs a public table that is not yet wired in. The publisher ships it as a zip file whose CSV has a messy header.

**Choose the kind.** A source's `kind` tells the fetch script how to handle it. REFERENCE-DATA.md offers five options for new sources: `csv` saves the file as-is, `zip` unzips and then ingests, `pdf` produces `policy/*.txt` through pdftotext, `cms-catalog` resolves the download from data.json by title, and `mcd-coverage` handles a zip inside a zip. An ordinary archive calls for `zip`.

**Append the entry.** Sources live in the `SOURCES` list in `fetch-reference.js`. An entry has `name`, either `url` or `title`, `out`, `note`, and an ingest spec of this shape, where `?` marks an optional field:

```
ingest:{table, glob, opts?, select?}
```

Had the header been clean, `{table, glob}` would be the whole spec. Because this header is messy, the preferred fix is a `preprocess` hook that emits a clean CSV, rather than a growing pile of `read_csv` options.

**Test against the cache.** Once the files have been downloaded, you can rerun only the ingest step:

```
node scripts/fetch-reference.js <q> <name> --ingest-only
```

Here `<q>` is the quarter and `<name>` is the new source. The `--ingest-only` flag checks the `read_csv` options against files that are already cached, so nothing is downloaded again.

**Write it down.** The messy header is a per-source quirk and belongs in `scripts/CLAUDE.md`. The mapping from detector to table goes into REFERENCE-DATA.md.